Devon, a marketing major, has saved dozens of "magic prompts" from social media in a notes app. Some produce decent results and many do not, and he suspects he is collecting tricks without actually getting better at working with AI.

AI Fluency for students on Claude Academy takes a different route. The course deliberately sets shortcuts and prompt tricks aside and builds lasting skills through the 4D Framework, whose four parts are Delegation, Description, Discernment, and Diligence. Its aim is for students to collaborate with AI effectively, efficiently, ethically, and safely, both in their studies and in career settings. For Devon, that means replacing the notes app with the course, which covers practical applications in academic work and career planning, the two areas where he already reaches for a chatbot.